Months after launch, a book-club discussion app decides to show members' full names. Existing members logged in with a Claude account and approved only `openid email offline_access`. The developer enables `profile` on the app's **Permissions** tab, adds it to background refreshes, and gets `invalid_scope` anyway.

Signing in with Claude (a Beta Service, so details can change) returns `invalid_scope` for two different reasons:

1. The requested scope isn't allowed for the app. This comes from the pushed authorization request (PAR) endpoint or the token endpoint. Turn the scope on from the **Permissions** tab, or don't request it.
2. A refresh asked for a scope that the person didn't approve. Leave out `scope`, or send only approved scopes.

The book club has the second case, because the members never approved `profile`. Dropping `scope` from the refresh returns every approved scope that's still on for the app.